**Q: I assumed the roadmap-update skill in Anthropic's Product Management plugin was only for editing a roadmap I already have. We don't have one yet, so it's no use to us, right?**

That assumption is mistaken. Building a Now/Next/Later view from scratch, meaning a roadmap sorted into committed, planned and directional work, is one of the four situations that the skill's description names. The other three involve an existing roadmap: adding a new initiative and deciding what moves to make room for it, shifting priorities after new information comes in, and moving timelines because a dependency slipped. A team with no roadmap can use roadmap-update to create its first one, then use the same skill later when priorities or dates change.